The docx skill, one of the examples in Anthropic's article on creating Skills for Claude, suggests several ways to organize batches of tracked changes in a Word document. Batches can follow document sections ("Batch 1: Section 2 amendments") or change types ("Batch 1: Date corrections", "Batch 2: Party name changes"). They can be ordered by complexity, starting with simple text replacements and then tackling complex structural changes. They can also run sequentially or by proximity, as in "Batch 1: Pages 1-3" followed by "Batch 2: Pages 4-6".